**I keep raising the same failure from several spots in anthropic-sdk-python. My habit is a message-format constant plus a little `make_error()` helper. Okay here?**

The repository's CLAUDE.md contributor guide rules out that pairing. In Anthropic's Python SDK, an error raised from more than one place gets a named subclass, one per failure. For tools, the subclass derives from `ToolError`, the exception that tools raise for an expected failure.

A whole family of related errors also gets its own subclass, and `WorkloadIdentityError` is the guide's example. The rule is lighter for one-off cases: a message used only once can stay inline where it is raised.